`anthropic-user-profile-id` identifies the user profile on each request when one profile covers a whole Claude Platform application under Enterprise Frontier Safeguards (EFS). Set it on every request, and send those requests through the workspace that has EFS on:

```http
anthropic-user-profile-id: <your user profile ID>
```

The value is identical no matter which of your customers the request is for, so the profile doesn't distinguish them. Record the ID that you use for the customer alongside each message ID in your logs.